Only three machines in a surveying company's Kubernetes cluster can reach the network segment where its map-tile MCP server lives, and an administrator has tainted them to keep ordinary workloads away. The developer needs the pods that connect Claude to that server to run on those three machines.

The Helm chart of the Claude Enterprise MCP tunnel stack has two values for this case, both set in `values.yaml`. `tolerations` is the value for nodes with taints. `nodeSelector` is added to keep the pods on those nodes, which the surveying company needs because the other machines can't reach the server.

Each key should appear once in the file, since Helm silently keeps only the last block of a repeated key. If the stack is already running, the developer applies the change afterward.